# Disconnecting a customer from your side: API or Console?

A developer whose app uses Linked billing sometimes has to cut a link itself, for instance when a customer's contract with the developer ends. Linked billing lets an app bill Claude API usage to a customer's own Claude organization. It belongs to Claude Platform OAuth, a Beta Service whose endpoints, parameters and behavior can change. Two deliberate routes exist.

| Route | Who acts | Does Anthropic email the customer? |
| --- | --- | --- |
| Through the API | Your app's back end | Yes, to members with the Admin or Billing role |
| In the Claude Console | An Admin of your organization | No |

**Choose the API** when the disconnection is part of an automated flow in your product, or when you want Anthropic's email to go out alongside your own message.

**Choose the Console** when a person on your team handles a single case by hand. Your message is then the only notice that the customer receives.

Send your own notice in both cases. Anthropic makes no guarantee that an email is sent or delivered, so even the API route can leave the customer uninformed.

**What follows either route**

- Requests billed to that customer are typically refused within about 10 seconds, with `user_profile_billing_not_authorized`. This holds while your app still exists and no new connection has replaced the ended one.
- A request that still carries the ended connection's access token can fail with `401 authentication_error` instead, so handle both errors.
- The customer's profile reads **Unlinked** on your User profiles page.

The decision is reversible. If the customer returns, you can link them again with the same profile.